**Sprint planning question: is there work we're forced to schedule now that Claude's Files API left beta? Our requests all carry the old beta header.**

Nothing is forced. The Files API, which stores uploaded files for reuse by `file_id` in Claude API requests, is out of beta and needs no beta header, so new code can omit `anthropic-beta: files-api-2025-04-14`. Requests that still send the header keep working, and they keep returning the beta response shapes that your current code parses. Migration is therefore optional, and you pick the timing.

When you do schedule it, budget for more than deleting one line. Removing the header switches those requests to the stable shapes, including a different list response and different pagination cursors.